**Why long conversations can cost more on Claude Sonnet 5.6**

A multi-turn chat migrated from Claude Haiku 4.5, Claude Sonnet 4 or Claude Sonnet 4.5 may become more expensive on Claude Sonnet 5.6. The model's reasoning from previous turns remains part of the context, and the Messages API charges for it as input. The move also brings more room, both for what a conversation can hold and for how long a response can be, because Claude Sonnet 5.6 has a bigger context window and output limit than those three models.